# Passing an MCP tool's own error flag on to Claude

A result returned by an MCP (Model Context Protocol) server can carry its own error flag, even though the call completed. Rather than hard-coding success, the Rust client of the "Build an MCP client" tutorial (2026-07-28 docs version) hands that flag to Claude unchanged, and treats a missing value as false:

```rust
json!({
    "type": "tool_result",
    "tool_use_id": id,
    "content": payload,
    "is_error": tool_result.is_error.unwrap_or(false),
})
```

Here `id` identifies the `tool_use` request being answered and `payload` is the text sent back. The expression that forwards the flag is `tool_result.is_error.unwrap_or(false)`.